A graduate student is writing a thesis chapter on how tokens move from one blockchain to another. Her difficulty is method: transfers pass through different systems, and she wants a sound way to analyze them.

In the Allium plugin for Claude, the bridge-analysis component addresses this. Allium's listing in the Claude marketplace calls it a methodology playbook for analyzing cross-chain bridge and messaging-protocol data on Allium. A bridge carries assets between chains, and a messaging protocol passes messages between them. The playbook covers CCTP, LayerZero, Wormhole, Across, canonical/application bridges, and general lock-and-mint flows, in which an asset is locked on one chain and a counterpart is minted on another. For her chapter, she works with Claude and bridge-analysis to study those protocols in Allium's data.